**Q: I've got OpenShell installed, but I'd rather not work through every remaining step by hand. Can Claude Code do the setup with me?**

It can. Start Claude Code from the directory of the OpenShell demo in anthropics/claude-quickstarts:

```sh
cd managed-agents/self-hosted-sandboxes/openshell
claude "help me set up and run this self-hosted sandbox demo"
```

Claude Code reads the demo's `setup-skill.md` and walks you through it. The file has ten steps, beginning with the host check and ending with a policy for your own agent, and each step comes with the output to expect. It also includes a table showing where NVIDIA OpenShell documents every policy field.